**Running `/web-setup` after connecting GitHub in the browser**

*Last month I connected GitHub for Claude Code cloud sessions at claude.ai/code. If I run `/web-setup` now, do I end up with both connections? My new laptop doesn't have `gh` yet, if that matters.*

You end up with one connection, not two. `/web-setup` is the Claude Code CLI command that connects GitHub using your GitHub CLI (`gh`) token. When a browser connection already exists, it warns you that continuing replaces that connection for your cloud sessions.

The missing `gh` does matter. If the GitHub CLI isn't installed, or is installed but not authenticated, Claude Code opens the browser onboarding flow instead. To use the terminal route on that laptop, install the GitHub CLI and run `gh auth login` first.